**My Admin API key works everywhere except service accounts**

*I thought an `sk-ant-admin01-...` key covered the whole Anthropic Admin API. Invites and workspaces are fine, but service account calls get rejected.*

That's expected. The Admin API's service account endpoints accept only the `org:admin` OAuth credential and reject an Admin API key. Log in as an organization admin with the `ant` CLI:

```
ant auth login --profile admin --scope org:admin
```

The login opens a browser, asks you to pick the organization, and stores a refreshable token under `~/.config/anthropic/`. Then construct the Python client from that profile instead of the key:

```python
import anthropic

client = anthropic.Anthropic(profile="admin")
```

Calls under `client.beta.organization.service_accounts` (`anthropic>=1.1.0`) now use the OAuth token. Admin API keys also don't cover workload identity federation.